**Q: Two errors left in my C# upgrade to `Anthropic` v13: `MessageParamContent` isn't found, and I can't set `OutputConfig` on a beta user message. Related?**

Both come from the v13 split of messages into one class per role, which arrived with Claude API version `2026-10-21`.

The first is a rename. `MessageParamContent` is now `MessageContentParam`, and its beta counterpart `BetaMessageParamContent` is now `BetaMessageContentParam`. The words swapped places, which is easy to miss when you scan for the type. System messages are the exception to a plain find-and-replace, because they have content classes of their own: `SystemMessageParamContent` and `BetaSystemMessageParamContent`.

The second is a move. `ClearAt` and `OutputConfig` exist only on `BetaSystemMessageParam` in v13. `BetaUserMessageParam` and `BetaAssistantMessageParam` don't have them, so only a beta system message can carry either property.